**How `run_task()` finishes**

The Python `run_task()` loop in the Claude Cookbook's Claude API latency guide finishes when the model calls a terminal tool, the one that records its answer. If a reply contains no tool call, the loop sends one reminder as a user message and sets `nudged`. A second reply with no tool call ends the task with nothing recorded. `desk_agent` is the notebook's helper module, and `uses` holds the reply's `tool_use` blocks.

```python
recorder = next((b for b in uses if desk_agent.is_terminal(b.name)), None)
if recorder or (nudged and not uses):
    break
```